# Knowledge and manner: how static context and samples work together

A support prompt for Claude carries two kinds of material about a product. *Static context* states what is true of the business. *Sample interactions* show how a good reply uses those truths. Anthropic's Acme Insurance chatbot, a Python example on the Claude API that runs on Claude Opus 5.6, keeps the two visibly apart. Company and product constants such as `STATIC_CAR_INSURANCE` and `STATIC_ELECTRIC_CAR_INSURANCE` are wrapped in `<static_context>` tags. The samples in `EXAMPLES` get numbered tags of the form `<example N>`, and the rules in `ADDITIONAL_GUARDRAILS` are a bare numbered list under the line "Please adhere to the following guardrails:".

The simplest pairing concerns opening times. The general context block contains "Business hours: Monday-Friday, 9 AM - 5 PM EST", and the second sample puts it to use:

```text
<example 2>
H: Hi, what are your business hours?

A: Our business hours are Monday to Friday, 9 AM to 5 PM EST.
If you have any questions or need assistance, feel free to reach out during those times.
How else can I assist you today?
</example 2>
```

The fact comes from the context; the closing offer of further help comes from the sample.

A longer pairing appears in the third sample, where a shopper asks what Acme offers. `STATIC_CAR_INSURANCE` numbers five standard coverages: liability, collision, comprehensive, medical payments, and uninsured/underinsured motorist. The sample reply recasts them as bullets, names the optional extras (rental car reimbursement, roadside assistance, new car replacement) in one sentence, and asks whether the customer wants more detail.

Once the static content is written, Anthropic recommends adding no fewer than 4–5 such "good" interactions, chosen to be representative of the ideal customer conversation, to guide Claude's responses.